**Getting citations from fetched pages**

*I expected citations to come automatically whenever Claude reads a webpage. My Messages API responses using web fetch have none. What did I miss?*

Citations for fetched content are an optional feature of the web fetch tool, and you enable them in the tool definition. Add a `citations` object with `enabled` set to `true`. It is a nested object and sits beside `type` and `name`:

```json
{
  "type": "web_fetch_20250910",
  "name": "web_fetch",
  "citations": {
    "enabled": true
  }
}
```

Place that entry in the request's `tools` array. The setting is for the Messages API. On Claude Managed Agents, web fetch is on by default in the agent toolset but comes without `citations`.